Claude Opus 5 and Claude Haiku 5.5 share one way of turning off thinking on the Messages API: `thinking.type` set to `"disabled"`, permitted only at `high` effort or lower. The response then has only text and tool calls, and `thinking` takes no other field. In the Anthropic Python SDK:

```python
import anthropic

client = anthropic.Anthropic()

response = client.messages.create(
    model="claude-opus-5",
    max_tokens=1024,
    thinking={"type": "disabled"},
    messages=[{"role": "user", "content": "Translate to French: good morning"}],
)

for block in response.content:
    if block.type == "text":
        print(block.text)
```